**The setting that takes `"accept"`, `"hold"` or `"refuse"`**

A Claude Code configuration warning that lists the choices `"accept"`, `"hold"` and `"refuse"` means one particular setting holds a value that isn't allowed. That setting is `crossSessionInbound`. A near miss such as `"reject"` or `"allow"` is not on the list and triggers the warning, so the value has to match one of the three names.

```json
"crossSessionInbound": "refuse"
```